**Bash sandboxing in Claude Code and its limits**

Bash sandboxing in Claude Code, when required in managed settings along with a locked list of allowed hosts, restricts the hosts that sandboxed shell commands connect to. It is not a security boundary. Hooks, local MCP servers, and mods all run outside the sandbox, and by default developers are able to exclude commands from it. An organization limits anything else that runs on a developer's computer with its own device management and firewall tools.